Model support for vision, Claude's image-input feature, covers twenty model IDs:

| Family | Model IDs |
|---|---|
| Opus | `claude-opus-5-6`, `claude-opus-5-5`, `claude-opus-5`, `claude-opus-4-8`, `claude-opus-4-7`, `claude-opus-4-6`, `claude-opus-4-5-20251101` |
| Sonnet | `claude-sonnet-5-6`, `claude-sonnet-5-5`, `claude-sonnet-5`, `claude-sonnet-4-6` |
| Haiku | `claude-haiku-5-5`, `claude-haiku-4-5-20251001` |
| Fable | `claude-fable-5-2`, `claude-fable-5-1`, `claude-fable-5` |
| Mythos | `claude-mythos-5-2`, `claude-mythos-5-1`, `claude-mythos-5`, `claude-mythos-preview` |

Each of these models can be sent images through the Claude API as `image` content blocks.